**A customer disconnected their account while their agent session is still going. If I delete the credential, does the session notice?**

Yes, and you don't have to restart it. Claude Managed Agents (beta) re-resolves vault credentials periodically, both while a session is underway and across the lifecycle of the vault, which is the collection of credentials stored for an end user. Because of that re-resolution, deleting a credential takes effect in sessions that are already running. The same is true for archiving a credential and for rotating its secret.

Keep the word "periodically" in mind: the change arrives through re-resolution. Choose archive over delete if you want an audit trail, since archiving purges the secret but retains the record, whereas deletion is a hard delete.